**Q: When Claude asks for five tool calls in the same turn, does the Agent SDK run them all at once or one by one?**

It depends on the tool, and the rule is the same in the Python and TypeScript Claude Agent SDKs.

- **Read-only tools can run concurrently.** Examples are `Read`, `Glob`, `Grep`, and MCP tools marked as read-only.
- **Tools that modify state run sequentially.** Examples are `Edit`, `Write`, and `Bash`. Running them in sequence avoids conflicts.

So five `Read` calls requested in one turn can overlap, while five `Edit` calls execute one after another. Note that `Bash` is grouped with the state-modifying tools, and an MCP tool has to be marked read-only to qualify for concurrency.